A data engineer is building an agent that converts files from one format to another, and he can check each result against a known correct answer. He wants to know where to begin making it improve itself.

His domain is what the Warp team calls verifiable. For that case, Warp, which builds self-improving agents on the Claude Platform, recommends building the verification harness first and only then letting the agent tune against it. The cycle has four steps: generate a reference corpus, compare the agent's output to the reference, fix what differs, and repeat. For the engineer, that means assembling a set of correct converted files before anything else, then running the compare-and-fix cycle against them. Warp gives separate guidance for domains where output cannot be checked this way.